**Handoff memo for the new operator of our self-hosted Claude Managed Agents server**

You are taking over a deployment in which we run the Claude Managed Agents service and its sandboxes on our own infrastructure. The deployment consists of the server (`cma-server`), its PostgreSQL database (version 16 or later), and our sandboxes. Installing each release is our task.

**Getting to the download.** Our Claude Console organization already has access, so sign in to the Claude Console and switch to that organization. An organization without access would start differently, by contacting its Anthropic account team to request the download.

**Getting help from Claude.** Inside every release archive is `operator-guide.md`, the operator guide for that particular version. Have Claude read it. With that file, Claude can assist you in configuring and running the server and in writing code that connects to it. Since each guide describes its own version, use the copy from the archive of the release you are working with.

**The key your scripts use.** Setup generated our server API key, which authenticates requests to the server. If you have used the Anthropic-hosted Managed Agents service, think of it as filling the place that a Claude API key fills there.

**License terms.** The "Software License Agreement: Claude Managed Agents Server" governs the server software. You can read it at https://www.anthropic.com/legal/self-hosted-managed-agents-license.

**A security point to keep in mind.** The agent's `bash` tool is a real shell, and the worker that runs it provides no isolation. If you start a worker yourself, put it in a disposable container or VM that holds nothing we need to protect.